**Q: What was the default order of changes for the support-desk app in the single-agent-loop-kit as-tool plan?**

The plan in `anthropics/single-agent-loop-kit`, audited on 2026-10-09, listed four changes. The first was to merge `orders` and `shipping` into one subagent, which covered 56% of traces. The second was to fold `returns` into a skill plus tools (25% of traces); as the first fold, it also turns the router into the main agent. The third was to fold `account` (15% of traces). The fourth was to call `diagnostics` as a tool with a structured result (12% of traces). The list follows the plan's rule of merges first, then folds, then as-tool changes, with the highest traffic first inside each group.